**Troubleshooting Claude Code: "Stop hook blocked too many consecutive times"**

*Symptom.* Claude finishes its task but carries on working, and the turn finally ends with a warning that the Stop hook blocked too many consecutive times.

*Background.* Hooks are user-defined shell commands that Claude Code runs at set points in its lifecycle. A `Stop` hook can block Claude from stopping, which makes Claude continue. Claude Code limits this: after eight blocks in a row, with no tool call from Claude between them, it overrides the hook.

*Fix.* The script has to check whether it already triggered a continuation. Its JSON input carries a `stop_hook_active` field for this purpose. Read the field first and exit early when it is `true`:

```bash
#!/bin/bash
INPUT=$(cat)
if [ "$(echo "$INPUT" | jq -r '.stop_hook_active')" = "true" ]; then
  exit 0  # Allow Claude to stop
fi
# ... rest of your hook logic
```

Exiting with 0 here lets Claude stop. Your remaining logic goes below the check.

*Exception.* Some hooks legitimately need more than eight iterations to converge. For those, raise the cap with `CLAUDE_CODE_STOP_HOOK_BLOCK_CAP`.

*Checking the result.* Press `Ctrl+O` to open the transcript view. If your `Stop` hook returns an `additionalContext` field, a successful run shows up as a `Stop hook says` line. Any `systemMessage` text from a hook also appears there, but only on events that show it. To confirm that a hook ran at all, look for its effect, for instance a reformatted file.